**Decision guide: will this request in Claude for iOS need a permission?**

The Claude iOS app connects to other apps through your device's built-in sharing and permission systems, the same secure methods used with any iPhone app. Whether you must grant something depends on the feature. Find your task below.

**You want a text or email drafted.** No permission is required, because the draft travels through the built-in sharing system. Claude only creates new content and never reads your existing messages or emails, so it is the wrong tool for searching your inbox.

**You want to know when you're free.** Permission is required, since this reads your calendar.

**You only want to add an event.** Writing to the calendar can go through the system UI without permission.

**You want nearby restaurants or places on a map.** Permission is required when Claude needs your location. Members of Team and Enterprise plans can't access the location tool at this time.

**You want milk added to your grocery list.** You are prompted when Claude needs to access your reminder lists. Claude works with items inside existing lists and cannot create or edit the lists themselves.

**You want your runs or sleep analyzed.** Permission is required. Health features are in beta for Pro, Max and Ultra plans in the US only.

**You're unsure whether to agree.** Claude requests a permission only if a specific feature needs it, and declining is always possible. Refusing location access, for instance, still leaves you able to draft emails and use the other capabilities.